**Q: Swapped my forced `tool_choice` for `auto` so Claude Opus 5.5 stops returning 400. One-line fix, done, right?**

The 400 is gone, but so is a guarantee your code may rely on. With `{"type": "auto"}` in a Claude API request, Claude Opus 5.5 decides whether to call a tool, and a response can arrive with no call in it. Three additions cover the gap:

1. State the expectation in the prompt, for example "Use the get_weather tool to answer".
2. Inspect each response for a tool call, meaning a `tool_use` block, before the code that reads its input.
3. Retry the request when no call was made.

Any code that assumed a call is always present needs step 2 most. Execute the tool only when `stop_reason` is `tool_use`.